**My logged messages lost their role after calling `to_h`**

*Ruby, Claude SDK v2. I log `message.to_h` for debugging, and `:role` has vanished from the output. Is the role lost?*

The message still knows its role, and `message.role` returns it. In Ruby SDK v2 (API version `2026-10-21`), an instance built with `.new` leaves `:role` out of its `to_h`, and bracket access with `message[:role]` gives `nil`. For your logs, read `message.role` separately. The same change affects any code that collects roles through brackets, which now yields `nil` values:

```ruby
# Before
roles = typed.map { _1[:role] }

# After
roles = typed.map(&:role)
```

Messages that you write as plain hashes are not affected.